**A teammate wants to audit my prompt pick, but the reasoning is in a closed chat**

*I iterated on our Claude-powered support bot against a fixed eval and recommended variant v4. A colleague asked for the numbers, and half of them only appeared in my chat session. How should this have worked?*

The numbers belonged on disk before you chose. In eval hill-climbing (run the eval, change something, rerun, repeat), any metric that influences which variant wins goes in three places first: the result rows, the status table and the report. Your colleague should be able to open the flow directory, `.claude/hillclimb/<flow>/`, and confirm each figure from `report.html`, `narrative.md` and the per-round `vN/` files, with no access to your conversation.